Two things commonly stop a message card from displaying in a Zoom integration: a JSON payload that is invalid, and component types that are not supported. This pair of causes comes from the error-codes reference in the team-chat skill of the Zoom plugin, a Claude plugin in anthropics/knowledge-work-plugins, which files them as "Card not rendering" in its Message Rendering Issues group.